**Values of four MCP App color tokens**

`color-background-primary` resolves to `#FFFFFF` in light mode and `#30302E` in dark mode for an MCP App, an interactive interface inside a Claude conversation. `color-background-secondary` is `#F5F4ED` in light mode and `#262624` in dark. `color-background-inverse` is `#141413` in light mode and `#FAF9F5` in dark, and `color-text-primary` uses that same pair, `#141413` and `#FAF9F5`. The host client supplies all four as CSS custom properties.

```css
.my-app {
  background: var(--color-background-primary);
  color: var(--color-text-primary);
}
```